# Shortening long conversations without losing track of thinking

Long-running applications on the Claude API eventually trim their history, and trimming collides with preserved thinking. A replayed `thinking` block passes the *prefix check* only if everything before it is unchanged, and a summary that replaces older turns changes what comes before the turns that are kept.

Keep-tail and background compaction have an append-only client-side form only with on-demand compaction, the beta `compact-2026-09-04`. Moving to it is optional. A product can measure its existing scheme, pick `"error"` or `"drop_block"` for `prefix_mismatch_behavior`, and write the decision down.

Where your own code writes the summary or cuts the turns, two responses are valid: delete the thinking blocks from the kept turns, or send `prefix_mismatch_behavior: "drop_block"`, which has the API drop failing blocks so that the request succeeds. A planned drop following your own summary is a documented use.

Dropping has costs. The prompt cache is invalidated from the first dropped block onward. Claude can spend more output tokens working out reasoning that it can no longer read, and does so every turn if something changes every turn. Output quality and latency can be affected too, so run evals on your own workload before depending on the setting.

The setting repairs no edit. It belongs in measurement, in a recorded stopgap and in planned drops, and it should not stay on to cover a change that your code keeps making. If measurement turns up such a change alongside the summarizer, address the two in separate diffs and re-measure after each, so that either can be credited or rolled back independently.